**Walk me through the arithmetic. `thinking_turns` is 2, the reply before last had thinking, the last reply had none, and the user just asked something new. What survives?**

The older thinking is cleared. With `clear_thinking_20251015`, the thinking block clearing strategy in the Claude API context editing beta (`context-management-2025-06-27`), N counts assistant turns whether or not they contain thinking blocks, and it includes the turn in progress. In your case the new user question starts a turn, and that turn in progress takes the first slot. The last reply takes the second slot even though it has no thinking. The reply before it falls outside the two counted turns. Setting `{"type": "thinking_turns", "value": 3}` would reach back far enough to keep its thinking.